**I've got three different share prices from three methods. How does the initiating-coverage skill turn them into one number?**

It uses a valuation bridge with a weighted average. The valuation-methodologies reference of the initiating-coverage skill (equity-research plugin, Anthropic's anthropics/financial-services repository) presents discounted cash flow (DCF), trading comps and precedent transactions in a single table showing each method's enterprise value, equity value, price per share and weight. Each price is multiplied by its weight, and the products are summed.

In the illustrative example, DCF's $42.00 at 50% contributes $21.00, trading comps' $45.00 at 30% contributes $13.50, and precedent transactions' $48.50 at 20% contributes $9.70. The weighted-average price is $44.20 per share. The reference also says always to present a valuation range rather than a point estimate.